Nonprofit staff use a grant-writing assistant for quick questions most days and for exhaustive proposal reviews near deadlines. Its developer swaps tool lists back and forth to control when parallel helpers may launch.

One tool description can hold both behaviors. In Anthropic's orchestration mode example for the Claude API (Python, `claude-opus-5-6`), the `Workflow` tool, which runs subtasks as parallel agents, is opt-in by default:

```python
"Opt-in: only use this tool when the user explicitly asks for a workflow, or when a "
"system message confirms that orchestration mode is on.\n\n"
```

A second rule makes that opt-in standing for as long as a system message confirms the mode is on, and reverts to the first rule once a system message says it is off. The app flips the mode with mid-conversation system messages, whose support depends on model and platform. Fan-out multiplies token usage, so the mode suits deadline weeks.